Claude in Chrome is a browser extension for talking to Claude in a side panel, and its conversations reach the Compliance API (Claude Enterprise only) in three kinds. Local sessions run on the user's machine in the classic side panel or from a scheduled shortcut; the local session endpoints return them with `product_surface` `claude_in_chrome`. Cowork sessions in the cloud come from the remote session endpoints as `cowork_remote`. Chats in the unified Claude experience come from the chat endpoints. Export all three, since an organization can have more than one kind.